The pandas method `to_string()` and the standard library function `json.dumps` are how the Claude Cookbook notebook "Claude Skills for financial applications" gets data to Claude's Excel skill (`xlsx`). Both are called inside a Python f-string prompt. Tabular holdings from the DataFrame `portfolio_df` are cut to chosen columns and the first 10 rows, then rendered as text, while the `sector_allocation` dictionary becomes indented JSON.

```python
prompt = f"""
Section 1 - Holdings (top of sheet):
{portfolio_df[["ticker", "name", "shares", "market_value"]].head(10).to_string()}
Section 1 - Sector Allocation:
{json.dumps(sector_allocation, indent=2)}
"""
```